"Set up CMEK with AWS KMS" is the customer-managed encryption key (CMEK) procedure for organizations whose Claude Console sidebar doesn't display **Account managed by AWS**. It is one of two AWS paths for CMEK. The other is the Claude Platform on AWS procedure, meant for organizations that do see the label. On that second path, you create an AWS KMS key inside your own AWS account and then attach the key to a workspace.